**Decision guide: driving the tool loop in Go, Java or Rust**

Claude's SDK tool runner (beta) executes tools, handles the request/response cycle and keeps conversation state. Your language determines whether it is available, how you drive it and where tool results get modified.

**If you write Rust,** there is no tool runner to choose. Use the manual tool-use loop, where your own code handles tool calls and results.

**If you write Go,** give `client.Beta.Messages.NewToolRunner` two arguments: an `[]anthropic.BetaTool` slice and an `anthropic.BetaToolRunnerParams` whose `BetaMessageNewParams` field carries the model, token limit and messages. One call to `RunToCompletion` returns the last message along with an error. Below, `searchDocuments` is a tool and `messages` is a `[]anthropic.BetaMessageParam`.

```go
runner := client.Beta.Messages.NewToolRunner(
	[]anthropic.BetaTool{searchDocuments},
	anthropic.BetaToolRunnerParams{
		BetaMessageNewParams: anthropic.BetaMessageNewParams{
			Model:     anthropic.ModelClaudeOpus5_6,
			MaxTokens: 1024,
			Messages:  messages,
		},
	},
)
finalMessage, err := runner.RunToCompletion(ctx)
```

**If you write Java,** describe the input as a class carrying `@JsonClassDescription`, with `@JsonPropertyDescription` on its fields, and create the tool with `BetaRunnableTool.of(InputClass.class, input -> ...)`. The tool is not a separate runner argument as in Go. Attach it with `.addTool(tool)` while building the `MessageCreateParams` for `client.beta().messages().toolRunner(...)`. Read the turns with `for (BetaMessage message : runner)` on the resulting `BetaToolRunner`.

**If you need to alter results before Claude sees them,** for instance by adding `cache_control` for prompt caching, Go and Java both do so on the inner content blocks that the tool returns. Other SDKs place the change elsewhere: PHP code builds and pushes the result manually, and Ruby code edits the runner's messages array.